Claude Enterprise and Claude Platform are the two routes that Anthropic's Claude enterprise solutions page offers to organizations. Claude Enterprise deploys Claude to the workforce, putting it in the hands of employees. Claude Platform builds Claude into the organization's own products. According to Anthropic, the same frontier models power every surface, from business apps to developer tools, so the two routes draw on the same models.